**Q: I enjoyed the Bedrock edition of Anthropic's Prompt Engineering Interactive Tutorial and would love to give something back, but I have no idea what needs doing. How do people find something to work on?**

Start with the existing issues on GitHub, and in particular any labeled 'help wanted'. The contributing guidelines for the Amazon Bedrock edition, in the anthropics/courses repository, call those issues a great place to start. They explain that the maintainers' projects use the default GitHub issue labels by default, and list seven of them: enhancement, bug, duplicate, help wanted, invalid, question and wontfix. More broadly, the guidelines recommend browsing existing issues as a way to find something to contribute on.